**What comes back for the oldest-item timestamp when nothing is queued?**

*Writing wait-time checks in Rust and Java for self-hosted Claude Managed Agents, and I'd like to handle the empty case properly.*

In the beta queue stats, `oldest_queued_at` holds the timestamp of the oldest item still in the queue, meaning one that is unclaimed, or claimed but not yet acknowledged. When no such item exists, the empty value depends on the language:

| Language | Field | Empty value |
| --- | --- | --- |
| JSON | `oldest_queued_at` | `null` |
| Rust, Python | `oldest_queued_at` | `None` |
| Java | `oldestQueuedAt` | `Optional.empty()` |
| Ruby | `oldest_queued_at` | `nil` |
| Go | `OldestQueuedAt` | `""` |

PHP names the field `oldestQueuedAt` like Java, and C# names it `OldestQueuedAt` like Go.